`MobileRTCMeetingService` is the Zoom iOS SDK object that supplies the breakout room helpers. After importing `<MobileRTC/MobileRTC.h>`, an app obtains it with `[[MobileRTC sharedRTC] getMeetingService]`. Calling `getCreatorHelper` on it returns a `MobileRTCBOCreator` for creating rooms, and `getAdminHelper` returns a `MobileRTCBOAdmin` for managing rooms. The Breakout Rooms reference of the Zoom plugin for Claude shows the setup in Objective-C:

```objc
#import <MobileRTC/MobileRTC.h>

// Get meeting service
MobileRTCMeetingService *meetingService = [[MobileRTC sharedRTC] getMeetingService];

// Get breakout room creator (for creating rooms)
MobileRTCBOCreator *boCreator = [meetingService getCreatorHelper];

// Get breakout room admin (for managing rooms)
MobileRTCBOAdmin *boAdmin = [meetingService getAdminHelper];
```